**I assumed a summary could stand in for a pending tool result, since compaction replaces the history anyway. Wrong?**

Wrong, yes. The Claude API rejects an on-demand compaction request (beta, header `compact-2026-09-04`) when the last `assistant` turn ends in a tool call that has no results yet. The summarization call reads your tool definitions but never runs a tool, so it won't resolve the open call for you.

Finish the exchange first: run the tool, send that turn's tool results, and then send the request with `"compaction": {"type": "summarize"}`. If you use the SDK tool runner, calling `compact_before_next_turn()` in Python handles this ordering, because the runner waits until the current turn and its tool calls complete. Create the runner with the `compact-2026-09-04` beta yourself, as it doesn't add it.